**Q: Honestly, why police skill sharing at all? If people in our Claude Enterprise org build useful stuff, let it spread.**

The value you describe is real. A skill (a folder of instructions, scripts, and resources that packages a workflow for Claude) built by one member can codify what a team already does and spread it in a more uniform form, often faster and of higher quality. Members can also scale workflows that didn't exist before Claude. The risk of leaving sharing ungoverned is sprawl. An organization could end up with tens of near-duplicate skills, with untested workflows reaching teams that assume someone reviewed them, or with sensitive data made accessible because a project was shared organization-wide. Governance keeps the spread deliberate by deciding who may make and scale customizations.